**What happens when a query runs out of budget (Claude Agent SDK)**

Once spending hits the cap, Claude Code halts any background subagents (agent instances spawned for subtasks) still at work and turns down new ones with `Budget limit reached`. The result message tells the two outcomes apart. Below the cap, it shows `success` with an estimated cost. For a turn that reached the cap, the cost equals or exceeds the limit, so a cap of `5` can report more than `5`, and the subtype is `error_max_budget_usd`. The cap comes from `max_budget_usd` (Python SDK v0.2.127 onward) or `maxBudgetUsd` (TypeScript SDK v0.3.219 onward); older releases may behave differently.